Errors climbed right after a release, and the release manager is ready to roll it back. Yet when Lin reads the changes that shipped, none of them touch the failing area.

The example deploy-rollout triage reference in Anthropic's On-Call Kit suggests checking a second feed. A post-deploy regression with an unrelated-looking deploy diff, plus a flag ramp that advanced in the same window, usually points to the flag and not the deploy. A flag ramp is the stepwise rollout of a flag.

Lin should check the `flags` history for that window before blaming the deploy. The reference puts the habit this way: "the two change feeds are read together or not at all." Reading only the deploys feed would leave the flag change out of the picture.